To decide which workflows merit deeper integration, Jamf drew on its library of 285 documented use cases, treating it as a pipeline. This was the situation when Anthropic published its customer story on the company, which manages and secures Apple devices. For the more deeply embedded use cases, Jamf was then working on API-based implementations, and those ran through Claude on Amazon Bedrock.